`ANTHROPIC_ENVIRONMENT_KEY` and `ANTHROPIC_WORK_SECRET` are both access credentials for Claude Managed Agents self-hosted sandboxes, and they differ in origin and reach. You generate the environment key (`sk-ant-oat01-...`) in the Console, and it covers the work queue of one environment. The work secret is the `secret` that Anthropic issues on a work item when a worker claims it, and it covers one session only: posting that session's events and reading or writing its attached memory stores. Console-generated environment keys don't work on Claude Platform on AWS or Claude Models on Google Cloud (Anthropic managed).